**What an initial user message can contain**

Documents, images and text are the three kinds of block that the schema lists for a user message that a deployment sends to a session right after creation. The Anthropic Terraform provider names them `document`, `image` and `text`. They appear as nested types in an array, the read-only `content` list under `items.initial_events.user_message` in the `anthropic_beta_deployments` data source.

```text
user_message
  content        (Attributes List)
    document     (Attributes)
    image        (Attributes)
    text         (Attributes)
```